**Worked example: measuring user profile coverage with a usage report**

A team on the Claude API sends each end customer's user profile ID (a `uprof_` value) with its requests and wants to know how many arrive without one. It uses the usage endpoint of the Usage and Cost Analytics API, which is in beta. This measurement is available on the Claude API and on Claude Models on Google Cloud (Anthropic managed).

**Choosing the range.** IDs went live on Monday. The team picks Tuesday alone. A long range can time out, and it would mix in traffic from before any IDs were sent. The query waits until Thursday, because data usually shows up within 4 hours but can take as long as 24.

**Query.** The team sets `group_by[]=user_profile_id` and `limit=1000`, omits `time_bucket_width`, and pages through the whole report. Each profile with usage gets a row, and a row whose `user_profile_id` is `null` covers usage that named no profile.

**Cleaning the `null` row.** That row also counts usage that isn't a request, such as code execution container time. The team adds `product` as a second grouping and disregards rows where `product` is `null`. In this illustration, 200 of the remaining 10,000 `requests` have no profile, a gap of 2%.

**Interpreting the result.** A missed code path or a proxy that drops the header could explain the gap. The team also notes that its Claude Managed Agents sessions can't be attributed by adding the header, since sessions ignore it; that case goes to the account team.

**A result to distrust.** Had the report contained nothing but a `null` row, it might have been leaving the profiles out. The team would then count from its own logs or test each code path.